**In my OpenTelemetry traces for the Claude API, the request model and the response model on a Messages span don't match. Is that a bug?**

No. The `anthropic.messages.create` span, which the Anthropic SDK and the Claude API emit for Messages requests, tracks the two separately. `gen_ai.request.model` holds the `model` you sent, while `gen_ai.response.model` names the model that served the request. They differ in two cases: the request used a model alias, or a fallback model handled it. To see what actually answered, read `gen_ai.response.model`.

Two more string attributes identify the call: `gen_ai.operation.name` has the value `chat`, and `gen_ai.response.id` carries the response's `id`.